**New to Claude Code and a bit nervous. Can I get it to look around my repo and tell me what it intends to do before it starts the work?**

Yes, that's plan mode. It is one of Claude Code's permission modes (the setting for a session's baseline approval behavior), and its value is `plan`. While it's active, Claude researches the task and proposes changes. It is able to read files, search, and run exploration commands, and then it shows you a plan and waits for approval before beginning the work itself. To get there, cycle modes with `Shift+Tab` in the CLI, or use the mode selector in VS Code, the Desktop app, or claude.ai.